A weather-data company tunnels its sensor-readings MCP server to Claude. An engineer wants certificate renewal on a fixed schedule and has started a wrapper script that parses the expiry date to decide whether to renew.

That check is built in. In a Docker Compose deployment of MCP tunnels on Claude Platform (research preview) with programmatic access, the setup component's `renew-cert` command accepts `--renew-before=720h`. With that flag, the command is a no-op while more than 30 days of validity remain on the server certificate, which makes it safe to run on a fixed schedule.

The scheduled job runs this from inside the `mcp-tunnel/` directory:

```bash
docker compose run --rm setup renew-cert --output=dir:/data --renew-before=720h
```

When a renewal does take place, the proxy polls `tls.cert_file` and loads the new certificate without a restart.